**An approved shell command skipped after a restart**

After a restart, Claude Code may be unable to confirm that the shell has returned to the directory where you approved a command, and it then skips the command. The directory might have been removed or replaced, might sit outside the session's starting directory, or might need approval to enter or be off limits to examine. In a session that has been in a worktree, the message can say instead that the directory isn't tracked across a restart. Claude receives this as a command result opening with `This call was not run.`